**Q: I enabled a plugin in Claude Code and its hooks never seem to run. I have quite a few plugins on. Where should I look?**

Open `/plugin` and check for a name clash. A plugin's hooks can be left out when another enabled plugin has the same name. Claude Code 2.1.296 (October 9, 2026) added a note in `/plugin` on the affected plugin for exactly this case. If you see that note, look through your enabled plugins for a second one sharing the name. The note was new in that release, so confirm with `claude --version` that you're on 2.1.296 or later before reading anything into its absence.